**An over-limit memory error when the content fits**

On Claude Code releases earlier than v2.1.211, Claude could be told that the auto memory index was over its 200-line or 25KB read limit while the part that loads was small enough. The cause was that the raw file was measured, YAML frontmatter and comments included. From v2.1.211 the measurement covers loaded content alone, and since frontmatter and block-level HTML comments are removed before loading, they no longer count against `MEMORY.md`.